**Stopping narration before the answer**

A response that talks through its approach before delivering the result spends output tokens on narration, and each of those tokens adds to the wait on a Claude API call. A developer can remove the narration by telling the model what form the answer should have, ideally showing a sample of it in the prompt. This latency technique is called specifying the output shape.